**When client knowledge sits in one advisor's head**

A managing partner at an advisory firm notices that what clients say in meetings stays with whichever advisor heard it. Planners and service staff work from partial records, and nobody sees patterns across all the firm's clients.

Zocks, an AI assistant for financial advisors powered by Claude, addresses this problem. According to its Claude Marketplace listing, Zocks turns what clients tell advisors into one client profile that the whole firm can act on. It then uses that profile for three jobs:

- It finds growth opportunities and service gaps across the book, meaning the firm's existing set of clients.
- It flags life events for outreach.
- It keeps CRMs (customer relationship management systems), plans, and follow-ups current automatically.

For the partner, the profile is the shared record, and Zocks says these three activities all work from it.